Each year a portfolio manager at a logistics firm approves a funded, scheduled project to replace one old system. She has noticed that the loudest department usually wins, and that each project team starts from nothing. Has the firm matured or not? In Anthropic's code modernization playbook, the example maturity model calls this the Planned level, second of four, above Ad hoc and below Systematic and Optimized. At the Planned level, annual projects target specific systems and come with budgets and timelines. The playbook names two weaknesses. The choice of systems reflects politics over business value, and the efforts remain siloed, so that "each project reinvents the wheel." Both of her observations match that description, so having budgets and schedules puts the firm at Planned without lifting it higher.